**The eval ran on a locked-down box without Node. I figured I'd template a quick HTML index from the results myself. Fine?**

Not in the claude-api skill's eval workflow. The normal deliverable is the `report.html` produced by the skill's report builder, which runs under `node` or `bun`. Raw JSON is never the deliverable, and hand-rolled HTML isn't either, even when the builder can't run.

Check for `bun` first, since either runtime works. If neither `node` nor `bun` is installed, deliver a markdown table computed from `results.jsonl`, together with the paths to the trace files so readers can open individual transcripts. The table has a row per case, with its split and each variant's mean of the primary metric over status-ok reps.